**My manager wants a picture of where one rival company is strongest technically, with some example patents to back it up. Does the Patsnap IP Plugin have anything for that?**

It does. The `competitive-patent-analysis` skill in the Patsnap IP Plugin for Claude is meant for analyzing one company's strongest technology directions and its representative patents. Its description sets out two early checks. First, it tells Claude to confirm the company and its subsidiaries. Second, it tells Claude to verify patent families, with the condition "where data permits," so family verification depends on what the available data allows. The skill is scoped to one company at a time.